Predicting what a programmer will do next across a codebase is the job of one of the first features Cursor shipped in its AI coding platform. Having fast versions of Anthropic models available was important for it, according to co-founder Michael Truell, who brought it up while telling Anthropic which API features mattered for agentic coding. The feature is called Tab.